**Changing one field of a Claude Tag bundle**

To turn a bundle called "Support tools" into "Support and billing tools" without touching its description or its instructions for Claude, send only the new name:

```json
{"display_name": "Support and billing tools"}
```

Omitted fields stay as they were, so a body with just `description` or just `instructions` likewise edits that one field. The body goes to the bundle's own URL, built from its `id`: `POST /v1/organizations/claude_tag/bundles/$BUNDLE_ID`. That endpoint is part of the Claude Tag API, a beta for organizations on a Claude Enterprise plan.